**Why would Claude Platform on AWS get API features sooner than Amazon Bedrock? They sound like the same pipe.**

The difference is who operates the service. Anthropic runs Claude Platform on AWS itself, so its API surface matches the first-party Claude API with same-day parity. That parity has some per-feature exceptions, so confirm availability for any specific feature you plan to depend on.

Amazon Bedrock is partner-operated: AWS runs the service. Its release schedules vary, and it offers a subset of the features. AWS is involved in both, but on Claude Platform on AWS its part is the infrastructure for SigV4 authentication, IAM access control and AWS Marketplace billing, while on Bedrock it operates the service.